**Q: Quickest way to make Claude Code test its changes, no config?**

Put the check in your prompt:

```text
run the auth tests after, and keep going until they pass
```

This works for any task and needs no setup. It is also the least strict option, because Claude decides for itself when it's satisfied and nothing in Claude Code enforces the instruction.

Stricter choices exist when that isn't enough. The `/goal` command has a separate model check a condition after every turn, and a `Stop` hook lets Claude Code run your script when Claude tries to end its turn. With the prompt approach, ask Claude to show the command it ran and the output.